**Which word fits which CRM record when prompting Claude Tag**

A sales prospect that a team tracks in Salesforce, HubSpot or a similar CRM goes by two names when Claude Tag pulls CRM state into Slack: deal and opportunity, which mean the same thing. A customer record is called an account. The prompt `@Claude which deals are stuck in stage 3, and how long has each been there?` therefore asks about tracked prospects, while a request for account history asks about a customer record.